A travel-planning chatbot works well until a customer steps away for coffee. When she returns ten minutes later, her next message fails with a 404.

The bot uses Message Threads, a beta of the Claude Messages API that keeps a conversation on the server so later requests send only new messages. A thread expires 5 minutes after its last request. When the API can't continue a thread, it returns a 404 with `error.details.error_code` set to `thread_not_found` and doesn't say why. Expiry is only one of several causes.

The fix is a replay. Take the bot's own copy of the whole conversation and send it in a new create request: full `messages`, `system` and `tools`, plus `"thread": {"type": "create"}` and the `message-threads-2026-08-12` beta header. Later turns continue from the new response `id`. Threads are best-effort, so the bot must always keep that local history.